Spaces, dots and slashes are not permitted when labeling a request in a batch sent to Claude's Message Batches API, and neither is an empty string or anything past 64 characters. Letters, digits, hyphens and underscores are the full allowed set, as the pattern `^[a-zA-Z0-9_-]{1,64}$` shows. The field holding this label is `custom_id`, and each request needs its own unique value, for example `case_001` rather than `case 001`.